A data engineer at a fintech company maintains a reporting pipeline that tracks Claude token use and spending over time, both overall and per employee. During a cleanup she checks which of its calls Anthropic considers older.

Four analytics endpoints in the Claude API's beta Organization API are marked Legacy, and each covers a date range:

```
GET /v1/organizations/analytics/usage_report
GET /v1/organizations/analytics/user_usage_report
GET /v1/organizations/analytics/cost_report
GET /v1/organizations/analytics/user_cost_report
```

They are Get Token Usage Over Time, Get Per-User Token Usage, Get Cost Over Time and Get Per-User Cost. The two `usage_report` paths return tokens, and the two `cost_report` paths return cost in USD. The paths beginning with `user_` break the figures down per user, while the other two show totals over time. If her pipeline calls any of these four, it depends on a Legacy endpoint.